**bedrock-runtime + background compaction: how, and on what?**

Background compaction, where a summary request runs alongside the live conversation, is in beta on Amazon Bedrock (bedrock-runtime) through the InvokeModel API. Put the `compact-2026-09-04` beta in the request body. Sixteen models are listed:

- Claude Fable 5.2, 5.1 and 5
- Claude Mythos 5.2 and 5.1
- Claude Opus 5.6, 5.5, 5, 4.8, 4.7 and 4.6
- Claude Sonnet 5.6, 5.5, 5 and 4.6
- Claude Haiku 5.5

Claude Mythos 5 and Claude Mythos Preview are absent from this list. The plain Amazon Bedrock offering has a different list, so don't read these 16 as applying there.